An IT director at a logistics company counts the AI tools her staff have picked up. Dispatchers use one assistant, the finance team runs another, and a few engineers have built their own agents. She wants a single product that shows her what is in use across the company, keeps it safe and lets her manage it.

Runlayer is built for that job. It is an AI security and enablement platform powered by Claude, and it appears in the agents and products section of the Claude Marketplace at claude.com/marketplace/agents-products/runlayer. Enterprises use it to discover, secure and manage AI clients across the organization. The two halves of its description match her two concerns: security covers seeing and controlling AI use, and enablement covers helping employees build agents and hand them real work.